Screenplay coverage at a small film fund is drafted by a tool built on Claude Mythos Preview, which uses one setting to give short films a quick read and features a thorough one. The finance team asks whether the tool could move to a cloud marketplace.

The setting is the effort parameter, which controls how many tokens Claude spends, and on the Messages API it is `output_config.effort`. Claude Mythos Preview supports effort on the Claude API, through both the Messages API and Managed Agents. It is absent from the effort model lists for Amazon Bedrock, Amazon Bedrock (bedrock-runtime), Claude Platform on AWS, Claude Models on Google Cloud and Microsoft Foundry.

The fund can keep Claude Mythos Preview on the Claude API, or move and choose a model that the destination lists for effort, such as Claude Opus 5.5, then evaluate the levels again on its own scripts.